**Air-gapped rollout of Claude Desktop on 3P. What's the order of operations?**

Check the system requirements for Claude Desktop on third-party (3P) first, then deploy the offline installer in four steps:

1. On a connected machine, download the offline installer from your platform's download URL. For Linux, also download the package's signature and check it.
2. Turn off automatic updates by setting `disableAutoUpdates` to `true`.
3. Turn off the model catalog with `modelCatalogEnabled` set to `false`, or point `modelCatalogUrl` at a mirror inside your network.
4. Bring the installer across your network boundary using your usual software-distribution process.

How step 4 ends depends on the device: Windows machines without the app, Windows machines with the standard package, and Linux machines each follow their own install procedure.